**A calmer interruption notice and one fewer prompt**

To make interruptions look less alarming, Anthropic switched the color of Claude Code's "Interrupted" message from red to grey. In the same update, users stopped being asked for approval before going into plan mode, because the permission prompt for that step was taken out. Both changes are listed in the Claude Code changelog under release 2.1.0.